**One Cloud KMS setup, three Claude products: what changes in the prerequisites**

Customer-managed encryption keys (CMEK) backed by Google Cloud KMS can be put to use in Claude Platform, Claude Enterprise, and Claude Models on Google Cloud (Anthropic managed). The requirements on the Claude side divide into a shared layer and a product-specific layer.

The shared layer concerns the organization as a whole. CMEK must be turned on for it, the Compliance API must be on, and Anthropic must have granted approval for Access Transparency. These three conditions name no product, so they hold for all three.

The product-specific layer looks like this:

| Product | Role of the person setting up | Further requirement |
|---|---|---|
| Claude Platform | Organization Admin | A workspace that retains data, ideally new |
| Claude Enterprise | Owner or Primary Owner | Knowing which features turn off or change |
| Claude Models on Google Cloud (Anthropic managed) | `roles/claude.admin` IAM role | Same workspace requirement as Claude Platform |

The preference for a new workspace has a specific cause. A customer's key does not take over what a workspace already holds, and that existing data remains under Anthropic's key. A team with a long-running Claude Platform workspace would end up with its earlier data still outside its own key.

The third row is best understood as a variation on the first. Claude Models on Google Cloud (Anthropic managed) inherits the Claude Platform items along with the ones that name no product, and it differs in two respects. The IAM role `roles/claude.admin` takes the place of Organization Admin, and the administrator opens the Claude Console from Google Cloud.